**How to write a security patch with a model**

Anthropic's guide "Using LLMs to secure source code" (May 27, 2026) describes working with Claude Opus to find and fix vulnerabilities. Its advice for producing the fix itself can be followed in four moves.

1. **Write the test first.** Create a new test that fails against the existing, vulnerable code. Implement the fix afterward, and confirm that this same test now passes and that nothing else has broken. The guide acknowledges that this is test-driven development. If the test is skipped, the fix can silently regress, and proving after the fact that the bug was real can be hard.

2. **Ask for the root cause.** The guide warns that models may address a finding narrowly, at the one call site where it was reported, and leave the underlying cause in place. Simply prompting the model to identify and fix the root cause can be effective.

3. **Attack the patch before shipping it.** A discovery agent is a model agent whose job is to look for vulnerabilities in source code. Start a new one and have it probe the patch the way an attacker would, to confirm that the patch is comprehensive.

4. **Shrink the change.** After the adversarial check, simplify any generated patch that is too invasive. A minimal patch is easier to review and less likely to introduce new bugs. The suggested prompt asks for "the smallest change that fixes the root cause—no refactoring, no drive-by cleanups, no reformatting."

Steps 2 and 4 are compatible: the patch has to reach the root cause, and among the changes that do so, the smallest is preferred.